**The example `code-reviewer` subagent for Claude Code**

`code-reviewer` is Anthropic's example Claude Code subagent for reviewing code. Its instructions tell it to run git diff to see recent changes, focus on modified files, and organize feedback by priority: critical issues (must fix), warnings (should fix), and suggestions (consider improving). Its frontmatter is:

```yaml
---
name: code-reviewer
description: Expert code review specialist. Proactively reviews code for quality, security, and maintainability. Use immediately after writing or modifying code.
tools: Read, Grep, Glob, Bash
model: inherit
---
```

Edit and Write are absent from the list, but the subagent can still change files through Bash.